**Our region's storage status is `active` but `failed_checks` isn't empty. I thought `active` meant verification was over for good. Is this a bug in the Claude API?**

It isn't a bug. In the beta Get Google-Managed Project Data Controls response for Claude on Google Cloud's Agent Platform, `active` means the configured Cloud Storage bucket passed verification and the region applies it. The status also carries a `validated_at` field.

Verification continues daily after that. On an `active` region, `failed_checks` lists the checks that the latest reported daily verification failed, and it is empty when that verification passed. Entries on an active region therefore describe the most recent reported daily run. Read each entry's `message` to learn what failed and, where you can fix it, what to change.